The CIO of a mid-sized machinery maker in Bavaria wants a large local IT provider to help his developers build software with AI agents. adesso SE, in the Select tier on the Claude Marketplace service partners page, describes itself as one of Germany's largest IT service providers. It reports more than 11,300 employees across the DACH region and Europe. As an Anthropic partner, adesso says it combines 25+ years of industry expertise with agentic software engineering built on Claude. For a German manufacturer, that listing covers both things the CIO asked about: a provider with a large presence in his region and development work that uses Claude.